**Untrusted text can make `ant` send a local file**

Imagine a script that copies outside text into a request body and passes it on stdin to the `ant` CLI for the Claude API. If one of those strings begins with `@` followed by a path, `ant` reads it as an `@file` reference, its syntax for inlining file contents, and sends that local file in place of the text. Prevent this by escaping the leading character in any string you don't control. In a JSON body the escaped form is `\\@`:

```json
{"name": "\\@notes"}
```